`mcp.max_result_bytes` controls how large a stored MCP result can be in self-hosted Claude Managed Agents. For agents that use MCP servers, set it to `102400` when upgrading from 0.16.0 or earlier, which preserves the earlier cap of 100 KiB. A bigger result can end its session permanently after a rollback. Take the setting out only when two things are true: you're sure of keeping 0.20.0, and your servers have enough memory for results of up to 8 MiB.